Omar is a junior backend developer at a publishing company. He has the URL for looking up one person in a Workspace and he has an API key stored in an environment variable, but he isn't sure where in the request the key belongs.

For the Claude API's Get Workspace Member endpoint, part of the beta organization reference, the documented example puts the key in the `Authorization` header as a bearer token. That means the header value is the word `Bearer`, a space, and then the key:

```bash
curl https://api.anthropic.com/v1/organizations/workspaces/$WORKSPACE_ID/members/$USER_ID \
    -H 'anthropic-version: 2026-10-21' \
    -H "Authorization: Bearer $ANTHROPIC_API_KEY"
```

Omar follows the same pattern and writes the header as `Authorization: Bearer $ANTHROPIC_API_KEY`. He keeps the double quotes from the example so that his shell substitutes the variable's value.